Requesting review for sign-up from your connector, a feature of the signing in with Claude beta, takes one Claude account holding two roles. In the Claude Console organization, the account needs the Admin role. In the claude.ai organization that owns the listing, it needs a role that manages the listing. On a Team or Enterprise plan, choose an Owner or Primary owner: the claude.ai Admin role can't manage listings, and a custom role might not work. Finding the connector in the Console requires the same pair of roles.